**`SubagentStop` hooks and structured output**

`SubagentStop` hooks were briefly able to block structured output and to read it in `last_assistant_message`. Claude Code added that ability in version 2.1.353 and reverted it in version 2.1.354, released December 21, 2026. The replacement named with the revert is a `PreToolUse` hook on `StructuredOutput`.